**Q: I labeled a test file and Claude opened it anyway. What should I check?**

Three checks apply to sensitivity label blocking, which is in beta for Claude Enterprise plans.

1. Confirm that the exact Microsoft Purview label or sublabel is on your blocked list. Blocking a parent label doesn't block its sublabels.
2. Allow time. Wait a few minutes after applying a label and try again, or wait 30 minutes after changing the list.
3. Review the SharePoint and Purview settings. For files, turn on co-authoring for files with sensitivity labels and PDF support, plus video support if you label videos. For email, include emails in each label's scope in Purview. Multi-Geo tenants run `Set-SPOTenant -EnableAIPIntegration $true` in each geo location.

The Microsoft 365 connector can't block a label that Microsoft doesn't report.